Campaign return is a view in the growth-pulse skill of Anthropic's small-business plugin, with two default measures. Return on ad spend is green at 3x or better, yellow at 1.5x to 3x, and red below 1.5x. The cost-per-lead trend is green when flat or falling, yellow when rising 0% to 25%, and red when rising more than 25%. The skill's thresholds file says its cutoffs should be tuned to the owner's actual targets.